**The missing vault is fixed, so why is the deployment still idle?**

Repairing the cause is only half of the recovery. Once a run hits a failure that a retry can't cure, such as a deleted or archived vault or environment, the API pauses the deployment, and the Anthropic Terraform provider never resumes it for you. After the fix, unpausing is a separate step that you perform. To confirm the situation, inspect the `anthropic_beta_deployment` resource: its read-only `status` reads `paused`, and the explanation is in `paused_reason`.